Which API version is a hand-written request to the Claude API using? The request answers that itself, by sending the value `2026-10-21` in a required header. A developer who works in cURL, or in a language without an official SDK, includes it alongside the content type and the API key. The header that holds the value is `anthropic-version`, shown here on a call to Claude Opus 5.6:

```bash
curl https://api.anthropic.com/v1/messages \
  -H "Content-Type: application/json" \
  -H "x-api-key: $ANTHROPIC_API_KEY" \
  -H "anthropic-version: 2026-10-21" \
  -d '{"model":"claude-opus-5-6","max_tokens":16000,"messages":[{"role":"user","content":"Hello"}]}'
```